**Custom tools: who decides what**

A custom tool in Claude Managed Agents (beta) is a user-defined tool that you add to an agent's configuration, separate from built-ins such as `bash` and `read`. It is the counterpart of a user-defined client tool in the Messages API. The work is divided in two: you specify which operations are available and what they return, and Claude determines when to call them and how.